**How can I make sure my Claude API calls use the newest release of the PDF Skill? Do I have to look up a version number first?**

A lookup isn't needed for that. Each Agent Skill entry in the `container.skills` list of a Messages API request has a `version` field, and the string `"latest"` makes the request use the most recently published version of that Skill. For the Anthropic-managed PDF Skill, the Python SDK argument reads:

```python
container={
    "skills": [{"type": "anthropic", "skill_id": "pdf", "version": "latest"}]
},
```

This `version` belongs to the Skill. The code execution tool, which Skills require, is chosen separately through its `type` in `tools`, for example `code_execution_20260521`.